**`AnthropicBedrock` and user profile IDs**

`AnthropicBedrock` is the SDK client for Claude on Amazon Bedrock (`bedrock-runtime`). Its equivalents are `AnthropicBedrockClient` (C#), `bedrock.WithLoadDefaultConfig()` (Go), `BedrockBackend` (Java), `Bedrock\Client` (PHP), `Anthropic::BedrockClient` (Ruby), and `bedrock::Client` (Rust). The latest version takes a user profile ID the same way as the `bedrock-mantle` client, which places the ID in the request body for you. An earlier version leaves the request unattributed to an end customer unless you add the ID yourself. Before upgrading, check which models need an earlier SDK version.